**`/init` and other tools' instruction files in Claude Code**

`/init` generates a `CLAUDE.md` for Claude Code and, while doing so, reads instruction files written for other coding tools and folds in the relevant parts. It reads:

- Cursor rules in `.cursor/rules/` or `.cursorrules`
- Copilot rules in `.github/copilot-instructions.md`

Setting `CLAUDE_CODE_NEW_INIT=1` extends the list with `AGENTS.md`, `.devin/rules/`, `.windsurf/rules/` or `.windsurfrules`, and `.clinerules`. The command incorporates what is relevant from these files into the new `CLAUDE.md`, the markdown file of persistent instructions that Claude reads at the start of every session.